**Can I download every file in a session's list and save it by name?**

*I assumed a session's file list on self-hosted Claude Managed Agents holds just the agent's outputs, each with a unique name. So I can loop over it and write each to its filename?*

Both assumptions are off. Your own uploads appear in that list too, and uploads can't be downloaded. In the Python SDK, test `file.downloadable` on each listed file and skip it when false.

Names aren't unique either: two files can share the same `file.filename`. Use `file.id` as the local name for each output instead. Listing and downloading need the `self-hosted-files-2026-12-09` beta, as the Files API is in preview on self-hosted servers.